# Design note: traffic from a console-managed Claude Code terminal

**Context.** In a Claude Desktop third-party (3P) organization, the Enterprise Admin Console can administer Claude Code in the terminal and in VS Code. A developer signs in to the organization from Claude Code, which then treats the console's values as managed settings and uses the organization's connection, meaning the provider or gateway on the **Connection** page.

**Where data goes while a terminal uses the connection.**

- Model requests and their content travel from the terminal to the provider or gateway, or to the provider's base URL if one is set.
- Telemetry, including the content that the administrator selected, goes to the OpenTelemetry collector if one is set.
- Anthropic is still contacted for the sign-in, for the console settings, and for a few other things, such as Claude Code's own telemetry.

**Hosts the terminal must reach.** Besides the provider or gateway that receives model requests:

```text
api.anthropic.com
platform.claude.com
```

Add the OpenTelemetry collector when there is one.

**Hosts the developer's browser must reach.**

```text
claude.com
claude.ai
assets-proxy.anthropic.com
platform.claude.com
captcha.claudeusercontent.com
hcaptcha.com
*.hcaptcha.com
challenges.cloudflare.com
```

Organizations that use single sign-on need three more in the browser:

```text
api.workos.com
auth.workos.com
sso.claude.com
```

**Helper scripts.** Two console fields can name a script: **Helper script** on the **Connection** page and **OTLP headers helper script** on the **Telemetry & updates** page. An organization that uses either one must install it for Claude Code in the terminal. Success in Claude Desktop isn't evidence that the script is ready, because a script that works there can fail in the terminal.